**I inherited a ticket classification prompt for Claude and need to audit it. Is there a checklist I can compare it against?**

Anthropic's example ticket routing prompt makes a handy reference. It has five key components:

1. **Ticket text:** the support request is inserted into `<request>` tags.
2. **Role:** Claude is told it acts as a classification system that carefully analyzes the ticket to determine the customer's core intent and needs.
3. **Output format:** a one-sentence summary goes in `<summary>` tags, followed by the label in `<intent>` tags.
4. **Valid intents:** the permitted categories are spelled out, in this case `Support, Feedback, Complaint`, `Order Tracking`, and `Refund/Exchange`.
5. **Few-shot examples:** a few sample requests appear with correctly formatted outputs, which improves accuracy and consistency.

Go through the inherited prompt and mark which of these five it contains.